A developer building a personal finance chat app gave Claude a price lookup named `get_stock_price` and described it in one line: "Gets the stock price for a ticker." Its `ticker` parameter is a bare string with no description. She wonders whether that is enough.

It is too brief. In the Claude API, a description like that leaves Claude with many open questions about how the tool behaves and when to use it. A good description covers what the tool does, when to use it, what data it returns, and what each parameter means. For this tool she would state that it retrieves the latest trade price in USD for companies on major US exchanges such as NYSE or NASDAQ, that it suits questions about a current price, and that it returns nothing else about the company. The parameter gets its own text:

```json
"ticker": {
  "type": "string",
  "description": "The stock ticker symbol, e.g. AAPL for Apple Inc."
}
```